Olivia administers developer laptops at a logistics firm. She distributes an extra certificate file to every machine and wants to know whether the Claude Code extension for VS Code honors it, and whether the extension treats certificates the same way as the command-line tool.

Claude Code 2.1.307 made two related changes. First, the VS Code extension's own requests and its voice dictation both now filter their trusted certificates as the CLI does. Second, the extension's own requests trust the file named by `NODE_EXTRA_CA_CERTS`, whether it is named in the environment or in user settings.

So Olivia points `NODE_EXTRA_CA_CERTS` at the certificate file in either of those two places. The changelog attaches that second change to the extension's requests; for dictation it lists the certificate filtering.